**Stopping a pipeline from applying stray files**

A pipeline that walks the entire repository will apply any file resembling a Claude Managed Agents resource, wherever it sits. Listing just the resource folders that exist in the project, for example `agents` and `environments`, keeps look-alikes elsewhere in the repo out of the walk. The job should also start in the folder containing `claude-lock.json`, the record of managed resource IDs, usually the repo root. Both practices apply to running the Anthropic CLI's `ant apply` (2.18.0 or later) in CI.